When an investigation of a Dagster+ deployment from Claude turns to assets, five tools are relevant. `get_asset` and `get_assets` are named for the assets themselves, `get_asset_location` and `get_assets_locations` for their locations, and `list_asset_checks` for asset checks. The Claude marketplace plugin that provides this group of asset tools, among 24 tools in total, is Dagster+ MCP.